The Enterprise Frontier Safeguards (EFS) setting on a Claude Platform workspace switches off Anthropic Human Review for that workspace, whether the workspace is new or already existed. Human Review is the review that an Anthropic team performs on what safety monitoring finds. One side effect reaches beyond the single workspace: with Human Review off, Claude Code data sharing in the Development Partner Program ends for the whole organization. A company setting up its organization to offer EFS to customers should expect both changes.